**Q: Why doesn't job-post-builder just rewrite my interview guide into its own better structure?**

The job-post-builder skill in Anthropic's Small Business plugin gives two reasons for preserving the format of a document you already have. First, it holds that a person who has settled on a format has usually settled on it for a reason. Second, it says that a silent rewrite "reads as the skill knowing better." For those reasons the skill directs Claude to follow your existing interview guide, job post or offer letter as the template, and to ask before adding anything that your version lacks.